Rafaela leads infrastructure at a furniture retailer and needs a clear yes or no before replacing her Claude Code runners. Her network test shows nearly every line passing and one failing, and a colleague suggests that is close enough.

For Claude Code's self-hosted Agent Proxy (public beta), the bar is exact. The runner egress rule, which limits what runners can reach, passes when the egress check script, `egress-check.sh`, run under the rule, starts every line with `PASS` and exits 0.

When the `FAIL` is on a line for a kernel setting or for a path that should be blocked, Rafaela checks the matching setting of the egress rule, then removes or changes whatever lets a request through. One exception applies: if a cloud control covers metadata, a `cloud credentials` line can print `FAIL`, and she checks instead that no credentials or token come back.